**Q: My Zoom integration requests a fresh access token before every API call. A colleague says a token is good for an hour and I should reuse it. True?**

Your colleague is right. The "User and Meeting Creation Chain" guide in the partner-built Zoom plugin (anthropics/knowledge-work-plugins on GitHub) lists caching access tokens as a best practice, since the tokens are valid for 1 hour. Store the token and reuse it within that hour instead of fetching a new one each time. The guide's provisioning examples fetch a single Server-to-Server OAuth token at the start and pass it to both the user-creation call and the meeting-creation call.